`SendLoop`, the frame-sending loop in the Zoom plugin's Send Raw Video example for the Zoom Video SDK on Windows, paces itself to the target frame rate. It sets a frame interval of `1000 / m_fps` milliseconds, times each frame with `std::chrono::steady_clock`, and calls `std::this_thread::sleep_for` for the remaining time only when that remainder is positive. The loop continues while `m_sending` is true and `m_sender` is non-null.

```cpp
auto frameInterval = std::chrono::milliseconds(1000 / m_fps);

while (m_sending && m_sender) {
    auto startTime = std::chrono::steady_clock::now();
    // generate and send the frame
    auto elapsed = std::chrono::steady_clock::now() - startTime;
    auto sleepTime = frameInterval - elapsed;
    if (sleepTime.count() > 0) {
        std::this_thread::sleep_for(sleepTime);
    }
}
```